A tutoring marketplace's backend has a helper that tidies every incoming identifier: it lowercases the text, strips punctuation and checks it against a pattern. A developer is about to pass Claude project identifiers through it before looking up each project's subject labels.

Those identifiers should bypass the helper. For project tags in the Admin API (beta, header `ce-project-tags-2026-10-09`), a project ID is an opaque string, meaning that code shouldn't interpret its contents, and it is sent unchanged. In Python, building the address for Get Project Tags looks like this:

```python
base = "https://api.anthropic.com/v1/organizations/apps"
url = f"{base}/projects/{claude_project_id}/tags"
```

The ID is stored as plain text exactly as received. The same handling applies to Update Project Tags, the `POST` request to that path.